To trim costs at peak hours, a food-delivery dispute bot's developer wants to lower the size at which an ongoing stored conversation gets summarized, changing the number from request to request.

On a message thread, an append-only conversation that the API stores, that number can't move. Threshold compaction (beta) on a thread relies on fixed fields: the `compact_20260112` edit and two beta headers, `message-threads-2026-08-12` and `compact-2026-01-12`. They go on the create request and on each request after it, with identical values, and that includes the `trigger`. The developer picks the threshold when creating the thread:

```json
{
  "context_management": {
    "edits": [{
      "type": "compact_20260112",
      "trigger": { "type": "input_tokens", "value": 100000 },
      "pause_after_compaction": true
    }]
  }
}
```

Threads take this edit on the Claude API, Claude Platform on AWS, and Claude in Microsoft Foundry, only with `pause_after_compaction` set to `true` and no `instructions`.